Copying a permission template from one resource to the next worked well for the developer of a ferry-timetable assistant, until she reached the URLs that receive notifications. Her template has a slot for "archive", and she cannot find a matching permission to put in it.

That slot stays empty, because webhooks on Claude Platform on AWS have no archive action. AWS IAM offers six webhook actions under the `aws-external-anthropic` prefix:

```text
CreateWebhook        POST   /v1/webhooks
GetWebhook           GET    /v1/webhooks/{id}
ListWebhooks         GET    /v1/webhooks
UpdateWebhook        POST   /v1/webhooks/{id}
DeleteWebhook        DELETE /v1/webhooks/{id}
RotateWebhookSecret  POST   /v1/webhooks/{id}/regenerate_signing_secret
```

Her template needs a new slot instead, for `RotateWebhookSecret`, the action that authorizes regenerating a webhook's signing secret. Removing a webhook goes through `DeleteWebhook`.